Nine topics in a vendor's AI contract are singled out for individual attention: audit rights, use restrictions, human review rights, incident notification, liability, intellectual property in outputs, model changes, confidentiality of inputs, and training on data. This list makes up the term-by-term review as it appears in the steps of vendor-ai-review, the skill for examining vendor AI terms in the ai-governance-legal plugin of Anthropic's claude-for-legal GitHub repository.